The optional list of strings `path_prefixes` narrows a Claude Tag Bundle credential to chosen URL paths. When a request to add a credential omits it, all paths get the credential. It doesn't replace `allowed_hosts`, the required list of strings that names the hosts getting the credential. Both fields are in the Claude Tag API, which Claude Enterprise organizations alone can use while noting that it is a beta.